The Zoom Video SDK's C++/CLI wrapper delivers preview frames as Bitmaps, while WPF code expects BitmapSource frames, so an event bridge connects the two. In the Zoom plugin's Windows guide, kept in Anthropic's knowledge-work-plugins GitHub repository, the C# interop layer converts each frame and re-raises its own `PreviewVideoReceived` event:

```csharp
var wpfFrame = ConvertBitmapToBitmapSource(e.Frame);
PreviewVideoReceived?.Invoke(this, new VideoFrameEventArgs(wpfFrame, "self"));
```

These two lines form the handler that the interop layer attaches to the wrapper's event, `_sdkManager.PreviewVideoReceived`.